Priced downtime, customer names and customer-notification deadlines are internal information for a plant, so the pages that carry them start out private and remain so until the user shares them. No skill shares them on the user's behalf. In Anthropic's Claude for Manufacturing plugin these pages are its two live dashboards: the downtime figures sit on the Operations dashboard, while the names and deadlines sit on the Quality Register.